`actor` and `created_at` on an `org_security_control_attestation_updated` activity both depend on how the Security posture attestation changed. In the Activity Feed of Anthropic's Compliance API, a person's change has a `user_actor`, and `created_at` is the time of that change. An automatic change, such as the one with `action` `lapsed`, has a `system_actor`. For an automatic change, `created_at` gives the time at which the change was recorded, and that can be later than the change itself.